`:admin` and `:master` are the two suffixes that end granular OAuth scopes in the Zoom Rooms Content table of the Zoom plugin's granular scopes reference, and they are not spread evenly. Each Digital Signage endpoint appears with both an `:admin` scope and a `:master` scope. Each Zoom Rooms background image library endpoint appears with an `:admin` scope only.

```
zoom_rooms:read:digital_signage_library_playlists:admin
zoom_rooms:read:digital_signage_library_playlists:master
zoom_rooms:read:background_library_content:admin
```